**Sort order of `GET /v1/organizations/external_keys`**

*My script treats the first item from the Claude API's external keys list as our oldest key, since lists usually start with whatever was made first. It's picking the wrong one. Why?*

Your assumption is reversed. The Claude API's List External Keys endpoint, `GET /v1/organizations/external_keys`, sorts by creation time with the newest first. The first entry in `data` on the first page is therefore the most recently created external key config in your organization.

To reach the oldest one, keep passing the response's `next_page` cursor as the `page` query parameter until `next_page` comes back null, then take the last item of that final page.